Calling `client.beta.messages.thread(...)` in the Python `anthropic` SDK (2.2.0 or later) returns a helper object and contacts no server. The helper manages a message thread, a beta Claude Messages API feature that stores a conversation server-side for a short time. The first `thread.send(...)` creates that thread, and each later one is a continue request, which carries only new messages.

```python
import anthropic

client = anthropic.Anthropic()

thread = client.beta.messages.thread(model="claude-opus-5-6", max_tokens=16000)  # no request
thread.send({"role": "user", "content": "Suggest a name for a bakery."})  # create
thread.send({"role": "user", "content": "Make it shorter."})  # continue
```